**What happens if my spreadsheet headers are missing or aren't what the TRES import expects?**

Two cases are covered by the tres-import-contacts skill in the TRES Finance plugin for Claude Code. If no "Contact Address" column can be found, the file is treated as unusable, and you are told which columns were found and which are expected. If the first row contains no recognizable column names at all, as when the file has no header row, the skill explains the expected format and asks you to fix the file. The expected headers are Contact Name, Contact Address and Contact Tag, matched case-insensitively and in any order.